Allow all for this website, Allow this time only, and Deny are the three responses a user can give when Claude asks to take an action in the Claude in Chrome Cowork side panel. These requests come before each action once work has begun, possibly after one or two clarifying questions from Claude. No plan is presented for approval at the start. The permission mode that produces this flow is "Manually approve," also called Manual.